"Standard data retention (30-day retention)" is the Claude Console option that turns on 30-day retention for a workspace. A platform with Legacy ZDR that offers zero data retention (ZDR) on Covered Models applies it to the workspace for customers who aren't eligible for ZDR. The steps are to select the "All other customers" workspace from the dropdown, select "Standard data retention (30-day retention)," click "Save," and accept the terms in the confirmation dialog.